**Adding another AWS account to Bedrock attribution**

Say your production AWS account already sends user profile IDs with its Claude requests on Amazon Bedrock, and a second account is about to start doing the same. The second account needs its own link first, since every AWS account that sends these IDs must be linked. The target of the link is the organization that creates your user profiles: one on the Claude API, or one on Claude Platform on AWS if you create them there instead.